# How much space each competitor gets in an asset-comps map

In Anthropic's asset-comps workflow (anthropics/life-sciences on GitHub), the synthesis phase writes a competitive map around one drug, the subject asset. Competitors are graded Level 1 to Level 4, and Level 1 competitors appear in the Main rivals table. Level and status decide a program's treatment.

| Program | Treatment |
|---|---|
| Marketed, Level 1 or 2 | One paragraph of 3-6 sentences: mechanism (one sentence), efficacy with specific numbers, safety with incidence rates, limitations and positioning |
| Minor standard-of-care drug | One bullet of 1-2 sentences under "Other programs", with no paragraph or category table row |
| Marketed, Level 3 or 4 | One bullet of 1-2 sentences |
| In development, Level 3 or 4 | One Pipeline table row |
| Pipeline, Level 1 or 2 | A paragraph (2-3 sentences late-stage, 1-2 early-stage) plus a Pipeline row |
| Withdrawn, any level | One Withdrawn/Failed row on what happened, why and the lessons, with no paragraph |

A minor standard-of-care drug is a marketed Level 2 drug present only as baseline care, such as an older generic, that the subject asset is unlikely to be compared with or replace. The usual first treatment keeps its Main rivals row even so. When unsure, Claude is told to write the paragraph.

Figures shown in a Main rivals or category table row are not repeated in the drug's paragraph, which interprets them for the subject asset and adds only what the row omits. A drug with no such row carries every figure in its paragraph. Some Level 1 programs share a group row in the Main rivals table. These are covered in their group's paragraph, and their figures go in their Pipeline rows.